**Can I report `created_at` as the time the user opened the conversation?**

Not reliably. On a local session in the Claude Enterprise Compliance API (a session on a user's machine), `created_at` is the UTC timestamp of the earliest Claude API call still retained. It differs from the real start in two situations. If the session was already running when capture began for your organization, the value is its first captured call. And as older calls pass the retention period, the value advances.

Since the timestamp can shift between runs, deduplicate on `id` whenever you re-walk `GET /v1/compliance/apps/sessions/local`. Store and compare `id` as an opaque string without parsing it, because its format might change without notice.